What should happen when a freshly applied Claude Platform configuration is planned a second time? Terraform should find nothing to do and print `No changes`. Any proposed change that did not come from your own edits is something to report as a bug in the beta Anthropic Terraform provider, through the GitHub issues of `anthropics/terraform-provider-anthropic`. The command for this check is `terraform plan`.